**Q: I pasted our bare tunnel domain into the claude.ai connector form. Was I supposed to add something? (Claude Enterprise MCP tunnel)**

Yes, two pieces are missing. The connector URL puts the route name in front of the tunnel domain as a subdomain and appends the path of the Model Context Protocol (MCP) server. A route is the tunnel stack's named pointer to one internal server. Given the tunnel domain `abc123.tunnel.anthropic.com`, a route called `docs` and a server path of `/mcp`, the Owner enters:

```
https://docs.abc123.tunnel.anthropic.com/mcp
```

Substitute your own domain, route name and path. Test the result from Claude, because only Claude can send requests to a tunnel domain; a browser or `curl` can't be used for the check.